**An engineer edited a setting on our EFS Cloud Storage bucket and objects stopped arriving. What's the safe way to put it back?**

For changed grants or settings on a bucket used with Enterprise Frontier Safeguards (EFS, in beta), run your apply again with the same values that you used before. Check that the plan destroys nothing.

That fix covers grants and settings only. A deleted custom role and a disabled key version each have their own `gcloud` fix: `gcloud iam roles undelete` within 7 days, or `gcloud kms keys versions enable`, after `restore` if the version is scheduled for destruction. If the cause turns out to be anything other than those three, contact your Anthropic account team.